**Design note: the Claude Code status line payload changes during a session**

We are laying out a status line, the bar that Claude Code fills with a script's output. The script gets one JSON object on stdin, whose top-level keys include `cwd`, `session_id`, `session_name`, `prompt_id`, `transcript_path`, `model`, `workspace`, `version`, `output_style`, `cost`, `context_window`, `exceeds_200k_tokens`, `prompt_cache`, `fast_mode`, `effort`, `thinking`, `rate_limits`, `vim`, `agent`, `pr` and `worktree`. Not every key is always sent, and some depend on how far the session has progressed.

**After the first user input.** `prompt_id` becomes available; before that it is absent.

**After the main conversation's first API response.** `prompt_cache` arrives (Claude Code v2.1.251 or later). Its fields are `warm`, `caching_observed`, `ttl` (for instance `"1h"`), `expires_at`, `requests`, `misses`, `expected_rebuilds`, `hit_ratio`, `cache_write_tokens`, `miss_recache_tokens`, `last_miss_at`, `last_miss_cause`, `miss_causes` and `recache_tokens_if_cold`.

**After the session's first API response, for some users.** `rate_limits` can appear for claude.ai Pro, Max and Ultra subscribers, or behind a Claude apps gateway that sets the user a spend limit. It contains up to three windows. Both `five_hour` and `seven_day` report `used_percentage` and `resets_at`. The `spend_limit` window (v2.1.251 or later) adds `used_usd`, `limit_usd` and `period`, for example `"monthly"`; these three can be absent and need v2.1.284 or later on Claude Code and the gateway.

**After a reset time.** Any window may be absent independently of the others, and Claude Code drops one when its `resets_at` time passes.

**Decision.** The cache segment and each rate limit window are separate optional segments, checked on every run, because a window seen earlier may be gone later.